A space next to `+` in a Claude Code key string changes its meaning, because spaces separate the keystrokes of a chord. Claude Code reads `ctrl+ k` as a chord of `ctrl+` followed by `k`. No keypress matches `ctrl+` on its own, so the binding never fires. Removing the space fixes it, and Claude Code writes a warning about the problem to the debug log.